A partly hidden hint is all that an automated job learns about a key's secret when it looks up Claude Platform API keys programmatically. The full value is never in the response. This holds for the key management endpoints of the Admin API, such as List API Keys and Retrieve API Key, which exist for organization admins who would like to handle keys through code. A nightly report built on them can show the hint beside each key but cannot print the secret.